**Q: Our script reads `incoming_organization_id` to see which organization was accepted into our Claude parent organization. Is that the right field, and how do I spot rejections?**

Switch to `incoming_organization_uuid`. In the Claude Compliance API feed (`GET /v1/compliance/activities`), the `org_join_proposal_decided` activity records an approve or reject decision on a proposal for an organization to join a parent organization. Its `incoming_organization_id` field (a value like "org_01HX...") is deprecated in favor of `incoming_organization_uuid`, the UUID of the proposed organization. Both fields are optional, and neither is set on events recorded before that field existed.

The same activity type covers both outcomes, so its presence doesn't mean that the organization was accepted. Read the boolean `approved`: `true` is an approval and `false` is a rejection.